# Test plan: fixtures for a Compliance API client

These cases exercise a client that exports claude.ai content for a Claude Enterprise organization. Each gives a fixture and the expected behavior.

**Routing by origin.** Feed in IDs from `files`, `generated_files`, `artifacts` and a `project_doc` attachment. Expect, in order, Download file content or Get file metadata; Download a Claude-generated file or Get generated-file metadata; Download artifact content or Get artifact metadata; and Get project document content or Get project document metadata. The first of each pair fetches content and the second fetches metadata only.

**Artifact request.** Use an artifact with one `id` and two `version_id` values. Expect two downloads, each passing a `version_id`, each parsed as JSON with `content`, `title` and `artifact_type`.

**Artifact digest.** Expect the client to encode `content` as UTF-8 and compare the result with `size_bytes` and `md5` from Get artifact metadata. Hashing the whole response body fails the test.

**Misleading format.** Serve plain text under a PowerPoint file name, with `mime_type` and `Content-Type` naming PowerPoint. Expect classification as text from the bytes, and expect `size_bytes` and `md5` to be treated as describing the stored content, not the upload.

**Claude Docs entry.** Return an item from List code artifacts with `artifact_type` set to `claude_docs`, empty `versions` and a `null` `published_version_id`. Expect a call to `GET /v1/compliance/apps/code/artifacts/{artifact_id}/content?multi_file_format=zip`, a download that is in beta.

**Unreadable tags.** Return 503 for a List chats page, as happens when even one chat's tags can't be read. Expect the client to retry the same request with backoff and not to advance past the page.